**Q: I deleted a BYOS recording in the Zoom web portal, so the file is gone from my S3 bucket too, correct?**

No, the file is still there. For Zoom Video SDK BYOS (Bring Your Own Storage) recordings, the Zoom web portal manages only the metadata, not the files in your Amazon S3 bucket. Deleting in the portal removes the metadata and nothing else.

You can restore that metadata from trash within 30 days, which re-enables playback. After 30 days the metadata is permanently deleted and portal playback is gone, though the files remain in S3. Because of these portal limits, the BYOS guide in the Zoom plugin for Claude recommends using APIs for full control over BYOS recordings.